**Q: Two IDs in the workspace rate-limit URL. Which is which?**

The Claude API's Set Workspace Rate Limits endpoint has two path parameters:

```
POST /v1/organizations/workspaces/{workspace_id}/rate_limits/{rate_limit_id}
```

`workspace_id` is the ID of the workspace whose limits you are changing. `rate_limit_id` is the `id` of the organization's rate-limit entry that you want to set overrides for. That second ID points to an organization-level entry, even though the override you write applies to the workspace. Both parameters are strings. Besides them, the endpoint accepts an optional `anthropic-version` header, for example `anthropic-version: 2026-10-21`. The limit values themselves go in the `limits` array of the request body, not in the URL.